A game studio retires its bug-triage agent by archiving it, then discovers that sessions are still working through reports. The developer also wants to clean those sessions up while keeping a few transcripts.

Archiving an agent in Claude Managed Agents (beta) does not stop its running sessions, so each session needs handling of its own. A running session can be neither archived nor deleted. The developer sends a `user.interrupt` event, which stops the model response, and waits for the session to go `idle`. Then there are two choices:

- **Archive the session.** The history is kept and new events are blocked. This suits the transcripts the studio wants to review.
- **Delete the session.** This is permanent and removes the record, the events and the sandbox.

The recommended order is to archive first and delete once the history is no longer needed.